Advisor billing in Claude Managed Agents (beta) follows the advisor model, the model that a session's primary thread consults for guidance. Consultations are billed at that model's rates, and they count against a session budget at its list price. A budget's amount is given in cents, so "500" is $5. Consultation tokens are reported twice: in the usage of the advisor thread that ran the consultation, and in the session's usage totals. Advisor models can't be used on Amazon Bedrock.